**Q: My understanding is that any open-source repo qualifies for OSS Scanner as long as the code is public. True?**

No. Being open source does not by itself make a project eligible for OSS Scanner, Anthropic's opt-in service that scans open-source projects for vulnerabilities at no cost. According to Anthropic's Oct 8, 2026 announcement, eligibility is decided case by case, and it is for projects with a critical impact on infrastructure and user security. For a project that is eligible, the route in is a pull request that its core maintainers submit to the OSS Scanner repository on GitHub.